# Design note: holding a Managed Agents event stream open in a shell demo

**Goal.** A presenter wants to ask a Managed Agents session a question from the terminal and show the reply as it arrives, using only the Anthropic CLI (`ant`) and its `beta:` subcommands.

**Constraint.** The command `ant beta:sessions:events stream` does not replay the past. It delivers only the events emitted after it opens, so a kickoff message sent first can produce events the script never sees. The order is therefore fixed: open the stream, then send. This is the stream-before-send pattern.

**Mechanism.** The stream has to stay open while a second command runs. Process substitution does this by attaching the stream's output to a file descriptor whose number is stored in `stream`. `$SID` holds the session ID.

```sh
exec {stream}< <(ant beta:sessions:events stream --session-id "$SID" \
  --transform '{type,text:content.#(type=="text").text,err:error.message}' --format jsonl)
sleep 1
# send with `ant beta:sessions:events send`, then read events from "$stream"
exec {stream}<&-
```

The last line closes the descriptor once reading is finished. The full loop requires `ant` 2.14.1 or later and `jq`.

**The pause.** `ant` gives no output when the connection is established, so the script has no signal to wait for. Starting the stream command first is not enough, because a message sent immediately afterwards can still outrun the connection. `sleep 1` gives the stream a moment to connect.

**Out of scope.** The design targets demos and interactive exploration. If the script grows into application code that reacts to `agent.tool_use` or `agent.custom_tool_use` events, reconnects after a dropped stream, or removes duplicates by checking against `events.list`, it should be rewritten with the SDK.